**`org_limit` came back `null` in my workspace rate limits. What does that mean?**

It means that the organization has no limit configured for that limiter type. In `items.limits` of the `anthropic_workspace_rate_limits` data source in the Anthropic Terraform provider, each element describes one limiter type, for example `requests_per_minute`. Its `org_limit` attribute is a Number holding the organization-level value for the same limiter type, supplied for reference. The workspace's own figure is in `value`, so you can compare the two on a single element. Any expression that makes this comparison should allow for `org_limit` being `null`.